**`type` and `id` on a Message Batches API batch**

`type` and `id` are two identifying fields on a batch object in the Message Batches API, which processes Messages requests asynchronously in bulk. In the output of the Claude Cookbook tutorial published October 8, 2024, written with the Anthropic Python SDK's beta batch methods, `type` has the value `'message_batch'`. The `id` begins with the prefix `msgbatch_`, as in `msgbatch_011FAkvqkL8pEskdyS3xdmNW`.

```
BetaMessageBatch(id='msgbatch_011FAkvqkL8pEskdyS3xdmNW', ..., type='message_batch')
```